Inscribe, which builds Claude-powered AI Risk Agents for banks and fintechs, used Claude to shorten the time spent reviewing for fraud. Anthropic's case study on the company reports that fraud review time fell from 30 minutes to 90 seconds. The case study states this as a 20x reduction and uses the figure in its title, "Inscribe cut time spent on fraud review 20x with Claude."